Plan the advisor tool (beta) upgrade as one change applied to new conversations. When the executor model becomes Claude Fable 5.2 or Claude Mythos 5.2, the advisor tool definition needs one of those two IDs as well:

```json
"model": "claude-mythos-5-2"
```

`claude-fable-5-2` also works. Existing conversations are the risk: the new value alters `tools`, and the API's prefix check returns a 400 error when content ahead of a resent thinking block has changed. A stopgap exists in beta, though it can raise output tokens: send the `thinking-binding-controls-2026-08-01` header and set `thinking.block_binding.prefix_mismatch_behavior` to `"drop_block"`.